**Worked example: giving users something to read while a Claude agent works**

Suppose a developer builds an application on the Claude API in which an agent makes a series of tool calls before it delivers an answer. The developer wants the application's users to have something to read during that stretch of work. A beta called progress notes from thinking is meant for this situation.

Progress notes are the short notes that Claude writes between tool calls. To receive them, the developer needs two pieces of information.

1. The setting is `thinking.display`, and the value that returns the notes is `updates`.
2. The beta header for the feature is `thinking-display-updates-2026-08-18`.

Once `thinking.display` is set to `updates`, the application gets the notes and can show them to its users as the agent works. Anthropic describes the aim this way: "so your users have something to read while an agent works."

This beta arrived as one of a group. On September 1, 2026, Anthropic's Claude changelog announced three API betas for more control over long conversations: per-message effort, turn-scoped system messages, and progress notes from thinking. The developer in this example needs only the third, because the goal concerns what users see between tool calls. Changing effort partway through the conversation or limiting a system message to a single turn would be jobs for the other two betas, and each of those has a header of its own. The header that belongs to progress notes is the one ending in `2026-08-18`.